"Configuration-Driven Behavior" is a pattern from the plugin-settings skill in the plugin-dev plugin (anthropics/claude-plugins-official). Hooks or commands read a field such as `validation_level` from the YAML frontmatter of `.claude/my-plugin.local.md` and branch on it. The sample file also contains `max_file_size`, `allowed_extensions` and `enable_logging`. In the code, `FRONTMATTER` is the text between the file's `---` markers.

```bash
LEVEL=$(echo "$FRONTMATTER" | grep '^validation_level:' | sed 's/validation_level: *//')

case "$LEVEL" in
  strict)
    # Apply strict validation
    ;;
  standard)
    # Apply standard validation
    ;;
  lenient)
    # Apply lenient validation
    ;;
esac
```